Claude Security is the hosted form of scheduled codebase scanning, as described in Anthropic's AI-native SDLC playbook of August 21, 2026. An organization connects a GitHub repository, and scans run on Claude Mythos 5 in Anthropic's infrastructure. Each finding is validated before it is reported and carries a confidence rating. Suggested patches are reviewed and applied in Claude Code on the web. The organization receives the findings without needing access to the model itself.